**Privacy Level for the Claude LTI Developer Key**

Privacy Level is an option under **Additional Settings** in the Claude LTI Developer Key, the Canvas key that supports the Claude for Education integration. For this key, the Canvas administrator toggles Privacy Level to **Public**. The step comes after entering the key's name, description and URLs, and before adjusting Placements and clicking "Save."